Thirteen Claude models can drive a desktop outside of beta through the Messages API on Amazon Bedrock (bedrock-runtime). The Fable family contributes 5.2, 5.1, and 5, while the Mythos family contributes only 5.2 and 5.1, since Claude Mythos 5 is not listed. The rest are Claude Opus 5.6, 5.5, 5, and 4.8, Claude Sonnet 5.6, 5.5, and 5, and Claude Haiku 5.5. What they share is support for the computer use tool, Claude's screenshot, mouse, and keyboard feature.